Every Friday, a team lead at a mobile game studio copies finished tasks, numbers and problems from the same three places into the same update. Anthropic's Claude Cowork product guide describes handing this recurring report to Claude Cowork by pointing it at a template file and at each place the content lives. The guide's example prompt reads:

```
Draft this week's eng update in the format of ~/Reports/weekly-template.md. Pull shipped items from my Asana "Done this week" section, key metrics from the CSV at ~/Reports/metrics.csv, and blockers from the #eng-blockers Slack channel since Monday. Save as weekly-update-2026-04-10.md.
```

The request ties each kind of content to one location: an Asana board for shipped items, a CSV for metrics and a Slack channel for blockers. According to the guide, what comes back is a filled-in draft that matches the template's structure and is grounded in real files and real messages.